Subtitle files pile up at a film localization studio, where Claude Sonnet 5.5 is meant to flag timing errors through a `report_issue` tool. A live request that compelled the call failed with a 400, and an engineer suggested a workaround: submit the same payload as bulk work and measure its tokens beforehand.

Neither route avoids the error. Forced `tool_choice` values, meaning `{"type": "any"}` and `{"type": "tool", "name": ...}`, get the same 400 on `count_tokens` and in Batches. The restriction belongs to the model, and it covers Claude Fable 5.1 and 5.2, Claude Mythos 5.1 and 5.2, Claude Opus 5.5 and 5.6, and Claude Sonnet 5.5 and 5.6.

The studio should change the payload itself, in all three code paths:

```json
"tool_choice": {"type": "auto"}
```

The prompt then tells Claude to use `report_issue`. Because `auto` guarantees no call, responses without one need a retry.